**Q: What are my options for stopping an MCP client from confusing one authorization server's response with another's?**

That confusion, when an attacker causes it, is called a mix-up attack. According to SEP-2468, a Model Context Protocol (MCP) proposal from 2026-03-25, OAuth specifications describe two mitigations. The first is requiring an issuer (`iss`) parameter, which identifies the authorization server behind the response. The second is using a distinct `redirect_uri` for every issuer the client interacts with. For MCP environments, SEP-2468 recommends the issuer approach: a per-issuer `redirect_uri` is not possible with Client ID Metadata Documents and is operationally expensive with Dynamic Client Registration. The SEP is Final and kept as a historical record, so confirm current requirements in the MCP specification.